**Update Plugin (Claude Platform Organization API)**

Update Plugin is the Claude Platform Organization API endpoint that changes which stored version of an organization-owned Plugin is served to members, for example to roll back to an earlier version:

```
POST /v1/organizations/plugins/{plugin_id}
```

Calling it pins the served version. After that, later uploads through this API are still stored, but they no longer change what members are served. Pinning cannot currently be undone, either through the API or in claude.ai.